Mei runs research computing at a university. She has a Google service account named `claude-gateway` that may call Claude models, but the pods meant to relay Claude Code traffic have no link to it yet.

Claude apps gateway on Google Kubernetes Engine (GKE) gets those credentials through Workload Identity, which Mei has already enabled on the cluster and its node pools. What remains is the binding: a namespace, a Kubernetes service account, an IAM grant and an annotation.

```bash
kubectl create namespace claude-gateway
kubectl create serviceaccount gateway -n claude-gateway

gcloud iam service-accounts add-iam-policy-binding \
  "claude-gateway@${PROJECT_ID}.iam.gserviceaccount.com" \
  --role roles/iam.workloadIdentityUser \
  --member "serviceAccount:${PROJECT_ID}.svc.id.goog[claude-gateway/gateway]"

kubectl annotate serviceaccount gateway -n claude-gateway \
  iam.gke.io/gcp-service-account="claude-gateway@${PROJECT_ID}.iam.gserviceaccount.com"
```

The member string names the namespace `claude-gateway` and the Kubernetes service account `gateway`. Pods that run with `serviceAccountName: gateway` then inherit the Google service account's credentials.